**What `next(e)` returns at sites Claude Code draws**

`next(e)`, called in a mod's `ui.render` hook at a render site that Claude Code already draws, returns a reference to Claude Code's drawing, `{ type: 'engine', ref }`. The exception is when a mod that runs later returned a tree of its own. The hook can return the reference as it is or place it in a `Box` beside its own elements. This JavaScript adds a line below the still-animating spinner:

```javascript
on('ui.render', { component: 'Spinner' }, async ($, e, next) => {
  const { Box, Text } = $.ui.resolve(e)
  const theirs = await next(e)
  return Box({ flexDirection: 'column', children: [theirs, Text({ children: ['under the spinner'] })] })
})
```